**Q: I'm sketching the sound and sharing parts of a Zoom Video SDK for Web app and want a starting list of event names. What does the Zoom plugin for Claude group under those headings?**

The partner-built Zoom plugin's events reference has a quick reference table that sorts events by category, and both rows you need have four entries. Under Audio it lists `current-audio-change`, `host-ask-unmute-audio`, `active-speaker` and `auto-play-audio-failed`. Under Share it lists `active-share-change`, `passively-stop-share`, `share-privilege-change` and `share-content-change`. Each name is what you pass as the first argument when registering a handler:

```javascript
client.on('event-name', (payload) => { /* handle */ });
```